**Q: I only have six documents ready for the legal-clinic plugin's setup. It should still run, just with less tailored results, correct?**

Correct. When a professor shares fewer than ten documents in the cold-start interview of Anthropic's legal-clinic plugin, the skill flags the practice profile, which is the clinic's saved configuration, as LIMITED DATA. The plugin still works, but three commands are affected:

- `/ramp`, the student onboarding, is thinner. It teaches the commands but not your clinic's specific procedures.
- `/draft` falls back to state defaults instead of your local formatting.
- `/client-letter` uses generic templates instead of matching your clinic's voice.

The interview's stated target is ten to twenty documents.